A product designer returned from leave to find a discussion that had run for hundreds of replies, and he doubted any assistant could take in all of it at once. Anthropic's customer case study on Slack points to the relevant property: the context window, which is the amount of text a model can consider together. The case study lists Claude's extensive context window as one of the technical advantages behind Slack's AI features and describes it as industry-leading. It credits that context window for two things: Claude's ability to process lengthy discussions, and its ability to provide personalized tone and format for user interactions. Both also appear among the results the case study lists for Slack's collaboration with Anthropic.